A gardening advice site wants a "pages consulted" panel beside each answer, with a headline, a link and some sense of freshness. The developer had planned to scrape every page for those details.

The web search tool on the Claude Messages API already returns them. After a successful search, the `web_search_tool_result` block has a `content` list, and each entry is a `web_search_result` object:

```json
{
  "type": "web_search_result",
  "url": "https://en.wikipedia.org/wiki/Claude_Shannon",
  "title": "Claude Shannon - Wikipedia",
  "encrypted_content": "EqgfCioIARgBIiQ3YTAwMjY1Mi1mZjM5LTQ1NGUtODgxNC1kNjNjNTk1ZWI3Y...",
  "page_age": "April 30, 2025"
}
```

For the panel, `url` supplies the address of the source page, `title` supplies its heading, and `page_age` says when the site was last updated. The fourth field, `encrypted_content`, is encrypted data that the application keeps and passes back to the API in multi-turn conversations.